Subscribing to `session.status_run_started` is the first step in triggering a self-hosted sandbox worker from webhooks in Claude Managed Agents (beta). You define a webhook endpoint in the Claude Console, set it to listen for that event, and have your handler start the worker each time the event fires. A worker is the process that claims work items from an environment's queue. Anthropic must be able to reach the endpoint. The Python, TypeScript, and Go SDK workers support this pattern, and the `ant` CLI worker does not.